**Making room for a CA on an MCP tunnel**

Freeing space among a Claude Enterprise MCP tunnel's certificate authorities (CAs) depends on whether any unrevoked CA is absent from your in-use list. An absent one gets revoked by an Owner. When all are accounted for on the list, none is revoked, and the option left is removing a cluster or host that shares its CA with no other install. Single-install tunnels, and tunnels with no such candidate, go to the Anthropic account team. The Owner makes the comparison under **Certificates**; research preview tunnels follow this from release 3.0.0.